An Owner editing the Inference hooks configuration during a circuit breaker trip should know that the change ends Anthropic's automatic checks for whether the AI security server has recovered. In this Claude Enterprise feature, a trip happens after sustained webhook failures and leaves enforcement stopped. There is a manual route back that involves no waiting period: at any time, the Owner can turn **Enforce verdicts** on again.